Two of the Customization Notes in the data-context-extractor skill's template, part of the data plugin in Anthropic's anthropics/knowledge-work-plugins repository, concern concrete detail. "Add specificity" tells Claude that generic advice is less useful than specific column names and values when it generates a data analysis skill. "Include real examples" says that sample queries should use actual table and column names.